A production supervisor has read through the draft of her plant's configuration and is ready to approve it. She is unsure whether she wants it kept only as files or also somewhere that each new task can find.

Step 11 of the `onboarding` skill in the Claude for Manufacturing plugin puts that choice into the approval question itself. The ask offers two answers. *"yes"* covers the files and both private pages, so every new task finds them. *"yes, folder only"* is the other answer, for keeping to the files.

The files are the two that `plant_setup.py find` names: the profile at `profile_path` and the rate values at `rates_path`. The folder in question is never the plant's export folder. Either answer counts only when it is given after the full draft has been shown, in a later turn than the one that displayed it.